A privacy rule, effective date or threshold cited by a skill in Anthropic's privacy-legal plugin should come with a four-part note: privacy law is moving, the point may have changed since training, it should be verified at a named source, and `references/currency-watch.md` should be consulted. That path leads to the document that prescribes the note, the Privacy Currency Watch, which lists the privacy law areas most likely to have moved and sits in the claude-for-legal repository.